# Troubleshooting: a device won't run in the Claude Code Desktop simulator pane

These entries cover the iOS Simulator pane in Claude Code Desktop, a public beta on macOS for Pro, Max, Ultra, Team, and Enterprise plans. Enterprise organizations with a HIPAA configuration enabled and users of a third-party provider don't have it.

**An error ends in `isn’t supported. Use an iPhone or iPad simulator instead.`**
Apple TV (tvOS) and Apple Vision Pro (visionOS) simulators need Claude Desktop v18.35363.0 or later, on top of the pane's normal requirements. Update with **Claude > Check for Updates…** and restart Claude Desktop.

**The pane works, but iPhone Duo testing doesn't.**
Check two versions. Claude Desktop must be v4.29.0 or later; the v1.24012.0 minimum covers only the pane itself, and the same update-and-restart fix applies. Xcode must be 27.1 or later with its iOS simulator runtime (iOS 27.1 for Xcode 27.1), since the iPhone Duo simulator comes with that runtime. Get a missing runtime from Xcode's Components settings. On a Mac with several Xcode installs, confirm with `xcode-select -p` that 27.1 or later is the selected one.

**The tvOS or visionOS runtime is missing.**
An Apple TV needs the tvOS simulator runtime, and an Apple Vision Pro needs the visionOS one. Both are downloads in Xcode's Components settings.

**Add simulator… offers no Apple TV or Apple Vision Pro.**
That item in the device list creates iOS simulators only. Create the device in Device Hub on Xcode 27, or under **Window > Devices and Simulators** on Xcode 26 and earlier.

**Your visionOS window is out of view.**
Claude can tap and type on an Apple Vision Pro simulator, but it can't look around or move through the room. Look or move until the window is visible, then ask Claude to check the app.